**Choosing the `model` value for a Claude Managed Agents agent**

A developer who ports a Messages API loop to Claude Managed Agents (beta) keeps the choice of model. The model and the system prompt remain the same fields, but they now belong to the agent definition instead of to each request. In the Python SDK, `client.beta.agents.create()` builds that definition, and this call adds the built-in toolset as well:

```python
agent = client.beta.agents.create(
    name="Log Inspector",
    model="claude-sonnet-5-6",
    tools=[{"type": "agent_toolset_20260401"}],
)
```

Before copying the model string from the old loop, compare it with the supported IDs, grouped here by family.

- **Fable:** `claude-fable-5-2`, `claude-fable-5-1`, `claude-fable-5`
- **Mythos:** `claude-mythos-5-2`, `claude-mythos-5-1`, `claude-mythos-5`, `claude-mythos-preview`
- **Opus:** `claude-opus-5-6`, `claude-opus-5-5`, `claude-opus-5`, `claude-opus-4-8`, `claude-opus-4-7`, `claude-opus-4-6`, `claude-opus-4-5-20251101`
- **Sonnet:** `claude-sonnet-5-6`, `claude-sonnet-5-5`, `claude-sonnet-5`, `claude-sonnet-4-6`
- **Haiku:** `claude-haiku-5-5`, `claude-haiku-4-5-20251001`

Two of these IDs end in a date, `claude-opus-4-5-20251101` and `claude-haiku-4-5-20251001`, and one has no version number, `claude-mythos-preview`. A loop that runs on `claude-opus-4-7` or `claude-sonnet-4-6` can keep its model through the migration, since both are on the list.

The model is one of several things that stay in the developer's hands. Custom tools, the settings for web search and web fetch, and injected context are also still yours to define. Context can reach the agent by three routes: the system prompt, file resources or skills.